**How a client talks to a Claude Managed Agents session**

To stop an agent mid-execution, a client sends `user.interrupt`; to allow or deny a gated tool, it sends `user.tool_confirmation`. It can also send `user.message`, `user.define_outcome` and `user.custom_tool_result`, while `user.tool_result` is available only for self-hosted environments. Whether something sent is still waiting shows in its `processed_at` field, which is null while queued and is present on every event. Each name follows the `{domain}.{action}` convention, and this `user` group makes up the user events of Claude Managed Agents.